**Where the Client ID and Tenant ID come from**

The two IDs that Claude Desktop on 3P asks for when setting up on-device Microsoft 365 access are the Application (client) ID and the Directory (tenant) ID, both shown on an Entra app's overview page. Without the registration command, an admin creates that app under **New registration** in the **App registrations** area of the Entra admin center. It accepts *Accounts in this organizational directory only*, and any name works, for example `Claude Desktop M365 Local`. This app serves the local Microsoft 365 connector.